Answering "What is the weather in Paris?" with a `get_weather` tool takes a cURL script two trips to the Claude Messages API. On the first, the script posts the question to `/v1/messages` for `claude-opus-5-6` along with the tool's definition in `tools`. The second trip returns the tool's result, such as "72°F and sunny", to the same endpoint. What prompts the second trip is a `tool_use` block in the first response, and `jq` can list any such blocks:

```bash
echo "$response" | jq '.content[] | select(.type == "tool_use")'
```